Priya, a graduate student, has a program that splits a research question into smaller parts, and she needs to know what each worker should do with its part. In "Building multi-agent systems: When and how to use them" (January 23, 2026), Anthropic's example worker is an async function, `research_subagent`, that has its own context window and starts from a fresh message list containing only its facet.

```python
from anthropic import AsyncAnthropic

client = AsyncAnthropic()

async def research_subagent(facet: str) -> dict:
    """Each subagent has its own context window"""
    messages = [
        {"role": "user", "content": f"Research: {facet}"}
    ]
    response = await client.messages.create(
        model="claude-sonnet-5-5",
        max_tokens=4096,
        messages=messages,
        tools=[web_search, read_document]
    )
    return extract_findings(response)
```

The call goes through the `AsyncAnthropic` client to `claude-sonnet-5-5`, with `max_tokens=4096` and two tools, `web_search` and `read_document`. Only the extracted findings are returned, so the lead agent that later combines results receives distilled output from each worker.